**Q: We've had an Anthropic organization for a while. When we set up Claude on Google Cloud, does it just plug into that one?**

It doesn't. Setting up Claude Models on Google Cloud (Anthropic managed) creates a new Anthropic organization for your Google Cloud project, separate from any Anthropic organization your company already has.

The new organization begins with a single workspace, called the Default Workspace. Everyone who calls the service needs that workspace's ID. You can recognize it by its prefix, `wrkspc_`, as in the placeholder `wrkspc_01AbCdEf23GhIj`. An admin usually runs the setup, copies the ID and passes it to developers, so ask your admin for it if the project is already prepared.